A ferry operator's timetable bot has an open ticket titled "update the old beta header," and the developer expects a one-line change. The bot calls a remote Model Context Protocol (MCP) server from the Messages API through the beta MCP connector, using the deprecated version `mcp-client-2025-04-04`.

The migration has two parts. First, change the beta header from `mcp-client-2025-04-04` to `mcp-client-2025-11-20`. Second, remove `tool_configuration` from the entry in `mcp_servers` and express it as an MCPToolset object in the request's `tools` array, tied to the server by name.

An old `allowed_tools` list becomes a toolset that is disabled by default with specific tools enabled:

```json
{
  "mcp_servers": [
    {
      "type": "url",
      "url": "https://mcp.example.com/sse",
      "name": "example-mcp",
      "authorization_token": "YOUR_TOKEN"
    }
  ],
  "tools": [
    {
      "type": "mcp_toolset",
      "mcp_server_name": "example-mcp",
      "default_config": { "enabled": false },
      "configs": {
        "tool1": { "enabled": true },
        "tool2": { "enabled": true }
      }
    }
  ]
}
```

A server that had no `tool_configuration` gets an MCPToolset with no `default_config` or `configs`.